Pods of a failed setup Job are allowed to stay while you stop a compromised Claude Enterprise MCP tunnel's stack on Helm, but only until the stored credentials are deleted. If they or their Job are still listed then, both the Job and its objects must go. An object that persists under Argo CD needs its `argocd.argoproj.io/hook-finalizer` finalizer removed, which `kubectl edit` can do. The command that selects everything named `mcp-tunnel-setup` is:

```bash
kubectl delete job,sa,role,rolebinding,netpol -n mcp-tunnel \
  --field-selector metadata.name=mcp-tunnel-setup
```